# Which Claude Tag deal prompt fits the question?

Claude Tag brings account and deal state from a connected CRM into a sales or customer-success team's Slack channel. An account is a customer record, and a deal is a sales prospect tracked in the CRM. All four prompts below need a Go-to-market connection in the channel, such as Salesforce, HubSpot or Gong.

**You need to know where one customer stands.** Ask for the account's state. Claude replies with last activity, open items and the owner of the next step.

```text
@Claude what's the state of the Acme renewal? Last activity, open items, and who owns the next step.
```

**You suspect deals are not moving.** Name a stage. The answer lists the deals stuck there and the time each has spent in it.

```text
@Claude which deals are stuck in stage 3, and how long has each been there?
```

**A customer call is coming up.** Request a pre-call brief, which sets what is in the system alongside what the channel has discussed.

```text
@Claude brief me on Initech before my 2pm: account history, recent activity, and anything discussed in this channel lately.
```

**The team wants a recurring view of the pipeline.** Schedule a digest. This one message is enough to set up a standing post to the team channel each Monday.

```text
@Claude every Monday at 9am, post a pipeline digest: deals that moved stage last week, deals stalled more than two weeks, and renewals due in the next 30 days.
```

Because it names what moved, what is stuck and what is coming due, the digest reads the same way from one Monday to the next. The first three prompts answer a question now, in the thread, while the fourth creates scheduled work.